**Why sessions still report the old version**

Kwame installed a newer Claude Code on a bare server this morning, yet a colleague's cloud session on that server still runs the previous release. He expected either his install or an automatic update to have reached it. The server hosts a runner for a Claude Code self-hosted environment, in public beta on Team and Enterprise plans.

By default, each session's child process runs the runner's own binary, and the runner turns off auto-update inside the sessions it spawns. Every session therefore runs the version installed on the host or built into the image, and a host-level update takes effect the next time the runner starts. Kwame's runner has been up since before his install, so it needs to start again. This describes the default; a runner that launches a different binary through `--exec-path` or a `command` hook runs that binary's version.